Setting `diagnostics.previous_message_id` to an earlier response's `id` triggers three steps in Claude API cache diagnostics. First, the API rebuilds the fingerprint (a lightweight record of hashes and token-count estimates) for the new request. Second, it compares that fingerprint with the one stored for the earlier request. Third, it attaches a `diagnostics` object to the response that describes the first point at which the two requests diverge.